On the same morning, a company's litigation counsel receives a new complaint and a separate letter from a supplier demanding payment. One is clearly a case; the other may or may not become one.

The litigation-legal plugin (GitHub repository anthropics/claude-for-legal) has a command for each:

```
/litigation-legal:matter-intake
/litigation-legal:demand-received
```

`/litigation-legal:matter-intake` suits the complaint. It asks uniform intake questions, writes matter.md and history.md, and appends the matter to the portfolio log, which status rollups and briefings read from.

`/litigation-legal:demand-received` suits the supplier's letter. It triages an inbound demand with an options analysis and a cross-check against the portfolio, and it hands off to matter intake if the demand graduates to a matter. Every output of the plugin is a draft for attorney review, not a legal conclusion.